Version 3 NCR records, meaning nonconformance reports that lack the fields added in version 4, have a defined handling in the NCR contract of the claude-for-manufacturing plugin in anthropics/claude-plugins-official. The consuming skill, `root-cause-capa`, degrades rather than blocks. It reads `qty_suspect`, the quantity of suspect parts, as possibly a minimum. It treats the escape, parts reaching a customer, as not ruled out. It also says that the record predates those fields.